**Q: I'd guess Tennr's recruiters had to learn to write formal engineering tickets before Claude Tag was any use to them. Was that the case?**

No. According to Anthropic's September 2026 article, recruiters filed requests for Tennr's offer portal in natural language, sometimes just a screenshot, and got production changes back within the hour. The teaching ran the other way: the team taught Claude Tag, which brings Claude into Slack, its ops conventions in-channel, and Claude adopted them going forward. These included an emoji status legend and a ticket format with numbered tickets, requester, commit link, screenshots, and a live test link. Abe Griffiths, Tennr's VP of Business Operations and Strategy, said "Claude Tag is what makes internal tooling viable at all."